**Q: I'm on an Enterprise plan and can't find Claude Docs, but my friend on Pro has it. Is it only for individual accounts?**

No, Enterprise plans get Claude Docs too. It's available on Free, Pro, Max, Ultra, Team, and Enterprise plans. What differs is the default: every plan except Enterprise has it switched on out of the box, which is why your friend on Pro already sees it. For Enterprise plans, the date it turns on by default is October 15, 2026. An owner of your organization doesn't have to wait for that date and can enable it earlier in Organization settings > Artifacts, at claude.ai/admin-settings/artifacts. If you aren't an owner, ask one to turn it on there.